**`validate_archive` and `validate_repository` in the Anthropic Rust SDK**

`validate_archive` and `validate_repository` are the two plugin marketplace validation methods in the Anthropic Rust SDK, both on `client.organization().plugin_marketplaces()`. Each has its own parameter type and its own `POST` endpoint, and neither path contains a marketplace ID. Awaiting either one returns the same type, `PluginMarketplaceValidationReport`.

| Method | Endpoint |
| --- | --- |
| `validate_archive(PluginMarketplaceValidateArchiveParams)` | `POST /v1/organizations/plugin_marketplaces/validate_archive` |
| `validate_repository(PluginMarketplaceValidateRepositoryParams)` | `POST /v1/organizations/plugin_marketplaces/validate_repository` |